Zero trust architecture, as Anthropic describes it in "Preparing your security program for AI-accelerated offense," means authenticating and authorizing every request between services as if it came from the internet. Anthropic recommends adopting it as part of designing for breach. For organizations that want a route there, the guidance names two references that provide staged adoption paths: CISA's Zero Trust Maturity Model and the NCSC's zero trust principles.